**Reading a Claude Enterprise organization's token usage by time period**

An organization on a Claude Enterprise plan that wants its token consumption split into minute, hour or day intervals has an older and a newer route in the Claude API. New integrations should call `GET /v1/organizations/analytics/usage`, part of the Usage and Cost Analytics API. Existing integrations may still call the legacy report, which needs an API key with the `read:analytics` scope and returns token usage in time buckets. That legacy report lives at `GET https://api.anthropic.com/v1/organizations/analytics/usage_report` and is named Get Token Usage Over Time.